**Q: New here. Can Claude Tag know something company-wide, like our naming rule, without being told in each channel?**

Yes, that is what workspace notes are for. They are Claude Tag memory notes that cover the whole workspace, and an organization-wide naming rule is a good example of what belongs in them. Claude adds workspace notes only from public channels, but it can use them in every channel, including private ones. It is designed to be selective about what it saves at this level: only what is useful in every channel, and only what no channel would mind everyone in the workspace reading. Context that concerns one channel goes in channel notes, which Claude uses in that channel only.